Each event in a moving company's booking chat is appended to the history as its own entry. A customer types "Is the piano included?", a moment later a slow crew-scheduling job finishes, and the app appends that output as the next entry. The developer assumed that the two entries stay independent.

On the Claude Messages API they don't: consecutive `user` messages are merged. The scheduling job is an async tool call, answered first with a `tool_result` that has `status: "running"`, and its later output is a late result. Because of the merge, whatever sits in the `user` message directly before the late result counts as coming before that result. The piano question therefore produces the 400 error `` `tool_result` blocks must come before other content ``.

When the app assembles `messages`, it should place the customer's question after the results, or drop it.